The ID token signature in Sign in with Claude (beta) is added by Anthropic to every ID token it issues, using ES256 or RS256. Its job is to let the receiving app confirm that the token is real and that Anthropic produced it. Verifying the signature is one part of handling the token. Once the signature passes, the app goes on to check the ID token's claims.